A veterinary clinic's practice manager must hire a receptionist. She has no job ad written, no consistent interview questions, and no time to compare a stack of applications.

The Claude Small Business plugin covers both halves of hiring with two skills, each a set of instructions for one task. First, job-post-builder writes a job post, a structured interview guide with a scoring rubric, and an offer letter template. It needs no connector; Docusign, Gmail and Google Drive are optional. When applications arrive, hiring-screener ranks applicants against the job's requirements, drafts replies, and schedules interviews, using Docusign, Gmail, Google Calendar, Google Drive, Gusto, Microsoft 365 and Trello by default.

She adds the plugin in Claude on the web or desktop, on a Pro, Max, Ultra, Team or Enterprise plan. She then types `/` to pick a skill or describes the job, and the judgment calls stay with her.